In late autumn 2026, a product manager runs a triage question through Anthropic's product-legal plugin from the claude-for-legal repository. Nobody on the team has touched the plugin's list of recent legal changes, `references/currency-watch.md`, since its last-verified date of 2026-05-10. Should the answer lean on it?

The file says no. A skill that reads it is to check the last-verified date first, and if that date is more than 90 days old, treat the file as stale and verify each entry before relying on it. In that case Claude is to say: "The currency watch was last verified [date] — [N] months ago. I'm using it as a checklist of areas to search, not as a source of current status." The file's reasoning is that a stale watch list is worse than none, because it looks current while being wrong.